Priya runs a document-drafting product whose customers have connected their own Claude Console organizations, so Anthropic bills them directly. Her support staff look up one account at a time, while her finance analyst wants every account's numbers pulled into a spreadsheet by script.

Her product uses linked billing, a beta feature in which the platform runs Claude for a customer and Anthropic charges that customer's organization. It gives platforms two ways to monitor each linked customer's usage. Support staff can open the User profiles page in the Claude Console and select the customer. The analyst can call the Usage and Cost Analytics API, also in beta, and group results by `user_profile_id`, the ID of the user profile created for each paying customer organization. Either way, Priya's team sees usage and its own costs, never what the customer actually pays.